**Q: Hi! We're planning a Claude Fable 5 integration, and someone told me the server is the only place where a refused request can switch models. True?**

That's only one of the options. For Claude Fable 5, a refused request can be detected and fall back to another model on the server or in the SDK. Falling back means that a different model gets the request after the refusal. The Claude cookbook covers this in the guide "Classifier fallback and billing for Claude Fable 5," available at https://platform.claude.com/cookbook/fable-5-fallback-billing-guide. It deals with detecting the refused request and falling back to another model in either location, so read it before deciding where your integration should handle the switch.